**A request with remote MCP servers worked yesterday and fails today**

Imagine an unchanged Messages API call to Claude that lists a remote Model Context Protocol (MCP) server in `mcp_servers` and now gets rejected. One explanation is that an organization admin switched off **Allow access to the MCP connector**, a Claude Console setting that is on by default and whose changes can take up to an hour to apply. The failure identifies this cause by its error code, `organization_mcp_servers_disabled`. While the setting stays off, Messages API requests that use the beta MCP connector's `mcp_servers` parameter fail with that code.